The `/semester-handoff` skill, part of the legal-clinic plugin in Anthropic's claude-for-legal repository, treats two things as consequential actions: closing a case and transitioning a case to a new student. Its gate for them is the supervision workflow set in the `## Supervision style` section of the clinic's configuration file:

```
~/.claude/plugins/config/claude-for-legal/legal-clinic/CLAUDE.md
```

That gate is reinforced by the Part 0 role check, which confirms that a licensed supervising attorney owns the setup.